`subject_prefix` is the field in a Claude Workload Identity Federation (WIF) rule's `match` block that is tested against a token's `sub` claim. Ending the value with `*` turns it into a prefix match. For Kubernetes, keep it as narrow as the workload permits, as in `system:serviceaccount:inference:inference-worker`. The broader `system:serviceaccount:inference:*` is appropriate only if all service accounts in the `inference` namespace should map to one Anthropic service account.